Carlos, a site reliability lead, sees spend under his name for a Slack thread where he never asked Claude for anything. He had only posted the opening message about an outage.

Claude Tag (Claude working in Slack) sometimes picks up work on its own, and that spend is attributed to a person in the thread where the work happened. The order is fixed. First comes the member whose message Claude acted on, if there is one. Failing that, it is whoever mentioned Claude into the thread. If nobody did, it is the person who started the thread, which explains Carlos's row. An exception applies when Claude, another app or a bot started the thread: work Claude started there on its own appears in the row with a null user ID.

The rows come from the Analytics API's beta cost endpoint grouped by `claude_tag_user_id`, on Claude Enterprise plans.